# Timeline: How the Zoom Plugin's Windows Chat Example Starts Up

The partner-built Zoom plugin in Anthropic's knowledge-work-plugins GitHub repository contains a C++ chat example for the Zoom Meeting SDK on Windows. Its complete integration code runs in a fixed order.

**1. The meeting status changes.** The callback `onMeetingStatusChanged(MeetingStatus status, int iResult)` acts only when the status equals `MEETING_STATUS_INMEETING`, so chat is set up once the app is in the meeting.

```cpp
if (status == MEETING_STATUS_INMEETING) {
    onInMeeting(g_meetingService);
}
```

**2. The chat controller is fetched.** `onInMeeting` calls `initializeChat`, which asks the `IMeetingService` for an `IMeetingChatController`, the object that exposes the chat API. A null pointer produces the log line "Failed to get chat controller" and the function returns.

```cpp
g_chatController = meetingService->GetMeetingChatController();
```

**3. A listener is attached.** The code creates a `MeetingChatEventListener`, the example's own class implementing `IMeetingChatCtrlEvent`, and registers it so that chat events reach the app. The `SDKError` that comes back is compared with `SDKERR_SUCCESS`.

```cpp
g_chatListener = new MeetingChatEventListener();
SDKError err = g_chatController->SetEvent(g_chatListener);
```

**4. A greeting goes to all participants.** After `initializeChat` returns, `onInMeeting` sends a message:

```cpp
sendMessageToAll(L"Hello everyone! Bot has joined the meeting.");
```

Inside `sendMessageToAll`, two calls on the message builder (an `IChatMsgInfoBuilder`) address the whole meeting. Receiver 0 stands for everyone, and the message type is set to match:

```cpp
builder->SetReceiver(0);  // 0 = everyone
builder->SetMessageType(SDKChatMessageType_To_All);
```